A takeover of message history puts the validity of the conversation in your hands for that iteration. The Claude SDK tool runner (beta) appends neither the turn's assistant message nor its tool results, so add both yourself if the turn should count. Make state changes conditional, which lets the loop still exit once Claude makes no tool calls. Cap the loop as well with `max_iterations`, written `maxIterations` in C# and PHP, `.maxIterations()` in Java, and `MaxIterations` in Go.